**Scope of `export ANTHROPIC_CUSTOM_HEADERS`**

`ANTHROPIC_CUSTOM_HEADERS` adds `Name: value` HTTP headers to Claude API requests from the latest version of the `ant` CLI, except on Claude Models on Google Cloud (Anthropic managed), where `ant` ignores it. Once exported, it affects more than `ant`: any other program in that terminal that reads the variable sends the headers as well, including Claude Code and programs that use the SDK.

```bash
export ANTHROPIC_CUSTOM_HEADERS="X-Team: docs"
ant --debug models list
```

The `--debug` flag prints the HTTP request and response to stderr, which shows the headers that this `ant` command sends.